**`client.Beta.Organization.Federation` in the Anthropic Go SDK**

`client.Beta.Organization.Federation` groups two beta sub-services in the Anthropic Go SDK. `Issuers` works with federation issuers at /v1/organizations/federation_issuers, and `Rules` works with federation rules at /v1/organizations/federation_rules. The two offer the same five method names: `New`, `Get`, `Update`, `List` and `Archive`. Each lists `Archive` instead of a `Delete` method.

```go
// POST /v1/organizations/federation_issuers/{federation_issuer_id}/archive
client.Beta.Organization.Federation.Issuers.Archive(ctx context.Context, federationIssuerID string, body anthropic.BetaOrganizationFederationIssuerArchiveParams) (*anthropic.BetaFederationIssuer, error)

// POST /v1/organizations/federation_rules/{federation_rule_id}/archive
client.Beta.Organization.Federation.Rules.Archive(ctx context.Context, federationRuleID string, body anthropic.BetaOrganizationFederationRuleArchiveParams) (*anthropic.BetaFederationRule, error)
```